**Choosing a status for an MCP task whose tool reported an error**

A tool can finish and return a result marked `isError: true`. No JSON-RPC error has occurred, so an MCP server tracking that call as a task (an asynchronous handle the client polls) puts the error details in `result` and MUST set the status to `completed`. Marking it `failed` is prohibited (MUST NOT), because that status is kept for protocol-level faults and is meant to stay distinct from other faults. The rule appears in SEP-2663, the Tasks Extension proposal created 2026-04-27; its Final text predates any later changes in the current MCP specification.